**Q: I assumed the Claude Enterprise model router re-picks the best model for every message I send. Doesn't it?**

No. Once Auto, the model router launched in beta on December 14, 2026, picks Claude Haiku 5.5, Sonnet 5.5 or Opus 5.5, the rest of the conversation generally stays on that model. The reason is the prompt cache, which lets Claude reuse the earlier conversation instead of reprocessing it with every message. Each model has its own cache, so switching models in the middle of a chat means reprocessing the full conversation at a higher cost. Staying on one model preserves the cache that the chat has already built.